**Worked example: a no-bid and what happens to it afterwards**

A no-bid is a decision not to respond to a solicitation. The go/no-go reference in grant-rfp-writer, a skill in Anthropic's Small Business plugin, says that both a go and a no-bid should be short and should name the reason. Its sample no-bid reads:

```
NO-BID — Solicitation W912-26-R-0043, HVAC maintenance, Fort Whitfield

Reason: mandatory past performance requires 3 federal contracts over USD 500k
in 5 years. Okonkwo Mechanical has 1 (USD 310k, 2024). Hard disqualifier in
Section L.

Worth noting: this recompetes in 2029. Two more qualifying contracts by
then makes it a real target.
```

The first paragraph cites the disqualifying requirement. A past performance threshold is a mandatory qualification, the kind of requirement written with "shall," "must," or "will be required to," which the reference treats as a disqualifier rather than a preference. Other mandatories that commonly end bids are licensing, insurance, match or cost share, named key personnel, and bid, performance and payment bonding. The list also includes a DCAA-adequate accounting system for some cost-reimbursement work, and facility or personnel clearances, whose long lead times are frequently fatal to a first-time bidder.

The second paragraph notes when the bid could become a target, which is where record-keeping comes in. Every no-bid is logged in the pipeline with its reason, because solicitations come around again and next year's decision then takes ninety seconds instead of an evening. A changed reason, such as more past performance, a newly issued certification or higher bonding capacity, is the signal to look again. The reference calls a no-bid list reviewed once a year, which becomes a target list, the skill's most useful product over time.